Shortcut, the spreadsheet tool from Fundamental Research Labs, saw measurable gains from each Claude model upgrade without requiring engineering work, according to Anthropic's case study on its use of Opus 4.6. For Nico Christie, who leads Shortcut, that pattern shapes how the team thinks about its roadmap: as Claude's capabilities improve, so does what Shortcut can offer its users.